Four Claude Code environment variables disable prompt caching per model, each when set to `1`:

- `DISABLE_PROMPT_CACHING_FABLE` applies to Fable models.
- `DISABLE_PROMPT_CACHING_HAIKU` applies to the default Haiku model, wherever it runs.
- `DISABLE_PROMPT_CACHING_OPUS` applies to the default Opus model.
- `DISABLE_PROMPT_CACHING_SONNET` applies to the default Sonnet model.

The global `DISABLE_PROMPT_CACHING` variable, which turns caching off for all models, takes precedence over these four.